`inline_agents` under `subagents` decides whether a Claude Managed Agents (beta) agent is limited to its roster, the delegates listed in `subagents.predefined_agents`. The default, `{"type": "enabled"}`, lets the agent also delegate to agents it defines itself. With `{"type": "disabled"}`, the roster needs at least one agent; otherwise the request is a 400.

```text
subagents: {"type": "enabled", "inline_agents": {"type": "disabled"}, "predefined_agents": [...]}
```

Here `[...]` must be non-empty. The setting is part of the `multiagent_20261001` block, a type not available on Amazon Bedrock.